**Predictable updates from Claude Sonnet 5.5 in human-in-the-loop work**

When a person supervises an agent's work, updates at known moments are especially helpful, such as a one-line statement of intent ahead of the first tool call and a brief recap when the turn ends. Claude Sonnet 5.5 provides these when asked. Wording that suppresses updates should be deleted beforehand, and "hold all findings for the final response" is an example of it. The request for updates at set points then goes in the system prompt.